Which of two video ads performed better? A freelance designer working for a skincare brand wants to know, but one version ran in different weeks and reached a different audience than the other.

The ads-creative-review skill speaks to this problem. It is one of the skills in Ads Reporting & Optimization, Automations.app's plugin in the Claude marketplace, and it is intended for use when creative performance is the primary task. The skill tells Claude to compare variants with comparable audiences, objectives, bidding, placements, dates and traffic.

Her two videos differ on at least two of those six points, audiences and dates, so they do not yet meet the skill's standard for comparison. She would look for runs of the two versions where all six conditions are comparable.